A junior engineer at a tutoring company writes a script that cancels a Zoom session. The reply comes back empty, and he wonders whether the cancellation failed.

The common-errors reference in the Zoom plugin, a partner-built plugin in Anthropic's knowledge-work-plugins repository, lists three success statuses for the Zoom REST API, each with its own action:

- `200 OK`: the request succeeded, so parse the response body.
- `201 Created`: a resource was created, so check the `Location` header for the new resource URL.
- `204 No Content`: the request succeeded and there is no body.

According to the reference, `204 No Content` is common for UPDATE and DELETE operations. If his empty reply carries status `204`, the deletion worked, and there is nothing to parse. When the same script creates a session and receives `201`, the address of the new resource is in the `Location` header.